**Valuing skill usage that seats already paid for**

Seat-covered usage contributes nothing to `estimated_overage_spend`, so that field cannot show the value of all the requests that involved a skill. For a measure that ignores how usage was funded, a Claude Enterprise organization reads `attributed_list_price` from the Claude API's Get Skill Usage endpoint (`GET /v1/organizations/analytics/skills`, `read:analytics` scope). That field prices the member requests attributed to the skill at rate-card list price, with seat-covered requests included. Since no discounts are applied, it should not be reconciled with billed spend or with the organization's spend reporting.